Product manuals for an appliance-repair helpdesk already live on manufacturers' websites. The current script downloads each one to a temp folder, reopens it, uploads it to the Claude API and deletes the copy.

The temp folder is unnecessary. In the Anthropic TypeScript SDK, the `file` parameter of `client.files.upload()` accepts a `Response` from the built-in `fetch`, so a URL's content can be passed along directly:

```typescript
await client.files.upload({
  file: await fetch("https://somesite/file")
});
```

A `Response` is one of four accepted forms. The others are a web `File`, an `fs.ReadStream` from Node's `fs.createReadStream()`, and the value returned by the `toFile` helper, which wraps data such as a `Buffer` or `Uint8Array`. A directly passed `Response` or `File` keeps the content type it already has, while a stream with no type is uploaded as `application/octet-stream`.